Developers who want working examples of the Claude Agent SDK to run on their own machine can turn to a set of demo apps from Anthropic, each illustrating a separate approach to building AI-powered applications with Claude. An important limit applies to all of them: they are meant for local development, so putting one into production or running it at scale is outside their intended use. The GitHub repository that holds them is `anthropics/claude-agent-sdk-demos`.